A site reliability engineer is preparing a quarterly cleanup. For each vault she wants its dates, and she needs to know how they are written and how to spot the vaults that were already retired.

Three attributes of each entry in `items` cover this in the `anthropic_beta_vaults` data source of the Anthropic Terraform provider (public beta). Both `created_at` and `updated_at` are strings holding a timestamp in RFC 3339 format. The string `archived_at` gives when the vault was archived, and it is null if the vault is not archived, so a null check separates the two groups:

```hcl
data "anthropic_beta_vaults" "all" {
  include_archived = true
}

output "archived" {
  value = [for v in data.anthropic_beta_vaults.all.items : v.id if v.archived_at != null]
}
```

She sets `include_archived = true` because that argument defaults to `false`, which leaves archived vaults out of the results.